**Revolut X in the Claude marketplace**

Revolut X is a plugin listed in the Claude marketplace on claude.com, where it carries the tagline "Manage your crypto portfolio". Its listing describes two kinds of work that Claude can do with it: looking up information in one person's exchange account, and reading live data about the market.

The account side is tied to the signed-in user. Claude can look up that user's Revolut X exchange balances and their orders, both working orders (those still active) and finished ones. It can also narrow in on a single order and inspect its fills, meaning the executed trades that complete an order in whole or in part.

On the market side, the listing names five kinds of live data:

- the market catalog
- tickers, which are current price summaries
- candles, which summarize price movement over a time interval
- order-book depth, the buy and sell orders standing at different prices
- public trades

The word "manage" in the tagline has a firm limit. According to the listing, the plugin "does not place, replace, or cancel orders." The tool names show the same boundary, since every listed tool starts with the prefix `revx_get_` and only looks up or reads data. A user can therefore ask Claude about the state of an existing order, but the plugin gives Claude no tool for creating a new order, swapping one for another or withdrawing it.